Byte-for-byte comparison by script is how old and new outputs are matched in Claude Code's Code Modernization plugin, provided the legacy code is able to run. Both versions receive identical inputs during `modernize-verify`. Timestamps and generated ids have to vary, so fields of that kind alone are masked, and the result names each one. A declared tolerance may be applied to floating-point output. When a person decides to accept a difference, the record keeps their reason alongside it.